**Full tool list for the Tropic plugin in Claude?**

The Tropic listing in the Claude marketplace names 14 tools:

- `get_supplier_intelligence`
- `get_negotiation_playbook`
- `run_price_benchmark`
- `list_supplier_products`
- `get_server_status`
- `query_contract_documents`
- `create_manual_benchmark_request`
- `list_price_benchmarks`
- `get_price_benchmark`
- `list_contracts`
- `list_expert_insights`
- `list_market_insights`
- `list_redundant_spend`
- `get_redundant_spend`

Judging by their names, four relate to price benchmarking, five to suppliers, negotiation and insights, four to contracts and redundant spending, and one, `get_server_status`, to server status. Tropic's tagline on the listing is "Save money on Software + AI contracts".